After connecting a newly built prompt-screening server, a developer at a game studio typed a shorter time limit, left the page and came back to find the old number. She also wonders what happens to writers' requests if her server goes down.

Both answers are in the Inference hooks settings for Claude Enterprise, which send prompts to an AI security server for an allow or deny verdict. When the endpoint is first saved, **Mode** under **Failure handling** defaults to **Allow the request**, and the prompt timeout defaults to 5,000ms. With that mode, a request proceeds to the model without inspection when the server is unreachable or verdicts time out.

The two controls save differently. **Mode** saves as soon as she selects an option, such as **Block the request**. A new **Prompt verdict timeout (ms)** value takes effect only after she clicks **Save changes**.